"Now resize the image you just made" only works if the follow-up request reaches the sandbox that holds the image. On the Claude API, files from the code execution tool carry over between requests through container reuse, and so do Python variables in the case of programmatic tool calling (tool calls made from a script in the container). The value to extract from the earlier response and send with subsequent requests is `container.id`.